When a coding task depends on information outside the project, such as the documentation for a library or an example of working code, the assistant needs a way to look online. Claude, working in the developer's terminal, can search for documentation, fetch code examples and do more on the web. This ability is called web access, and it is included in Claude Code, the command-line coding assistant from Anthropic.